According to the README of the Claude Customer Support Agent quickstart, AWS does not permit keys in Amplify to begin with "AWS". The project works around that restriction by putting a "B" in front of its AWS credential variables. As a result, someone deploying on AWS Amplify clicks "Advanced settings" and adds three environment variables, two of which carry the prefix:

```
ANTHROPIC_API_KEY=your_anthropic_api_key
BAWS_ACCESS_KEY_ID=your_aws_access_key
BAWS_SECRET_ACCESS_KEY=your_aws_secret_key
```